**What has to be pending for a budget increase to actually start work again?**

Something that paused at the budget and is still waiting. In a Claude Managed Agents (beta) session reporting `budget_reached`, that means a dynamic workflow run, a thread, or an unread ending notice (the notice the agent gets when a run finishes). A notice held by your own interrupt isn't counted as waiting.

If none of those is present, raising or removing the budget starts nothing. The session's response is a fresh `session.status_idle`, this time without `budget_reached`. Treat that event as confirmation that the budget no longer blocks the session, not as a failure, and send a `user.message` when you want the agent to carry on.